`limit` and `page` are the pagination query parameters of the List Connector RBAC Roles endpoint in the Claude Connectors API (beta, Claude Enterprise organizations only). `limit` sets the page size: the default is 20, the minimum 1 and the maximum 100. `page` takes an opaque cursor, namely the `next_page` value from a previous response. `next_page` is either a string or null.